**A closed phase is not proof of finished work**

In Managed Agents (Claude API, beta), a workflow run (background work that the session's agent starts) follows a plan with phases. A phase can close because the plan moved out of it or because the run ended, and the event reporting the close reveals neither the reason nor whether the work was completed. What a client can count on is pairing and order: one close for each `workflow_run.phase_started`, always earlier than `workflow_run.status_ended`. The closing event is `BetaManagedAgentsWorkflowRunPhaseEndedEvent`.